`claude self-hosted-runner setup`, the guided setup for a Claude Code self-hosted environment (public beta on Team and Enterprise plans), starts a local runner, the process that executes cloud sessions. Its last step can stop that runner; if you leave the setup before reaching that step, the runner keeps running. When the setup ends with the runner stopped, accept the offer to start it again, which requires Claude Code v2.1.341 or later. On earlier versions, follow `./runner-setup/CHEAT-SHEET.md` to start it.